**Q: Switched Claude Code to fullscreen rendering and `Ctrl+R` now pops up a dialog. How do I drive it, and can I limit it to this project?**

Fullscreen rendering replaces the classic inline history search with that dialog. Start typing to filter your past prompts, then move through the matches with `Up` and `Down`. A preview pane displays the beginning of whichever match is highlighted.

To narrow or widen the search, press `Ctrl+S`, which cycles among three scopes: this session, this project, and all projects.

When you've found the prompt, either `Enter` or `Tab` drops it into the prompt input. `Esc` cancels the search. Note the contrast with the classic renderer's inline search, where `Enter` executes the match immediately and `Esc` accepts it.